The Compliance API gives an organization's security tools read access to two kinds of data from the Security posture page in claude.ai, which compares Claude settings with Anthropic's recommended security controls. One kind is the changes that the page records, and the other is the current results. The changes arrive through the Compliance API's Activity Feed. An organization that already ingests that whole feed into its security information and event management (SIEM) system already has them.